**Q: What should the stub return for things like toasts, logs, and saving to the store in a Claude Code mod test?**

A: Use `() => ({ value: undefined })`. In tests run with `claude plugin test`, that stub (a hook that answers in Claude Code's place) fits `$.command.register`, `$.tool.register`, `$.ui.toast`, `$.ui.log`, `$.ui.status`, `$.ui.close`, and `$.store.set`. Register it with `on` under the call's name without the `$.` prefix. For `ui.toast` and `ui.log`, the text that your mod sent is `e.text`, so a stub can capture it for a later check:

```typescript
let toast
on('store.set', () => ({ value: undefined }))
on('ui.toast', ($, e) => {
  toast = e.text
  return { value: undefined }
})
```